All of Henrik's workloads run in a European AWS region, close to his engineers. He planned to follow the Claude apps gateway AWS walkthrough by changing only the region variable.

That change alone is not enough. The walkthrough assumes a US region where Amazon Bedrock serves the Claude models you need. It relies on the gateway's built-in model catalog, which resolves to `us.anthropic.*` inference profiles, and its IAM policy grants those ARNs:

```
arn:aws:bedrock:${AWS_REGION}:${ACCOUNT_ID}:inference-profile/us.anthropic.*
```

In a non-US region, Henrik must do two more things. He adds a `models:` block with the inference-profile IDs for his geography, and he changes the IAM policy's ARN prefix to match those IDs. If he picks a US region serving the models he needs, the built-in catalog and the example policy apply as written.